**Worked example: finding a route through Claude Academy's advanced MCP course**

A developer building with the Model Context Protocol (MCP) has three goals: to learn about notifications, to understand the StreamableHTTP transport, and to check her knowledge afterward. The Claude Academy course "Model Context Protocol: Advanced Topics" has material for each.

**Goal one: notifications.** She opens the part called "Core MCP features". Its topics are sampling, log and progress notifications, and roots, and each topic is taught as a lesson with a walkthrough lesson behind it. She takes "Log and progress notifications" and continues to the next lesson, "Notifications walkthrough". That walkthrough is number 4 of the 11 lessons and is listed at 15 minutes, so she sets aside a quarter of an hour for it. Should she later need sampling or roots, the same part offers "Sampling" with "Sampling walkthrough" and "Roots" with "Roots walkthrough".

**Goal two: StreamableHTTP.** This subject belongs to the part named "Transports and communication". It starts with "JSON message types" and "The STDIO transport". The three lessons she wants come after those: "The StreamableHTTP transport", then "StreamableHTTP in depth", then "State and the StreamableHTTP transport".

**Goal three: checking her knowledge.** The course finishes with "Assessment and next steps". In that part she finds the quiz, "Assessment on MCP concepts", along with the course's completion badge.